A consultancy builds the same tender-tracking agent, which pages through government procurement sites, for three clients. One uses the Claude API, one Google Cloud and one Microsoft Foundry. The lead developer fears maintaining three tables of allowed models.

One table can be enough. The browser use tool (`browser_toolset_20260801`) is available through the Messages API on an identical set of 14 models across the Claude API, Claude Models on Google Cloud (Anthropic managed and Google managed alike) and Microsoft Foundry (hosted on Anthropic):

- Claude Fable 5.2, 5.1 and 5
- Claude Mythos 5.2, 5.1 and 5
- Claude Opus 5.6, 5.5, 5 and 4.8
- Claude Sonnet 5.6, 5.5 and 5
- Claude Haiku 5.5

The hosting label matters for the third client. Microsoft Foundry (hosted on Azure) has a separate, shorter list of supported models.